`$.session.send` lets a Claude Code mod message a subagent it spawned, which includes resuming one. Suppose the mod resumed such a subagent, the user then stopped the running turn, and the subagent finishes before the user sends anything new. Its finish notice isn't lost: the notice waits, and it reaches the conversation after the user's next input. The mod has nothing to do in this situation. Claude Code v2.1.304 or later is required for this handling.